**Q: I'm new to the Claude API. I have some PDFs, a few plain text notes, and some content that mixes text with pictures. Can they all go in as "documents"?**

Yes. The Claude Messages API has a content block with `type: "document"`, and its `source` takes one of five forms:

- Base64 PDF: `type: "base64"`, `data`, `media_type: "application/pdf"`
- Plain text: `type: "text"`, `data`, `media_type: "text/plain"`
- Content: `type: "content"`, with `content` as a string or an array of text and image blocks
- PDF URL: `type: "url"`, `url`
- File: `type: "file"`, `file_id`

Your PDFs fit the base64 or URL form, your notes fit plain text, and the mixed material fits the content form. A note looks like this:

```json
{"type": "document", "source": {"type": "text", "media_type": "text/plain", "data": "Meeting moved to Friday."}}
```